**Q: I turned on web search in Claude and then sort of stared at the box. What kinds of things do people actually ask it? I'd like a feel for what's normal.**

Typical uses for Claude's web search are everyday lookups with a factual answer. You can check the weather, get information about a specific company, or retrieve recent news headlines. It also works for up-to-date details, for example "who won the Lakers game last night?"

These requests are all straightforward enough to answer with one or two tool calls, meaning individual actions such as running a search. That is the range where web search is Claude's best option. Something broader, like comparing several business competitors, is better suited to Claude's research feature.